**Q: Haiku in Claude Code: when is it the right pick, and when isn't it?**

Haiku is the model to choose in Claude Code when speed wins. It is best for quick questions, formatting, mechanical edits, and rapid iteration.

Large jobs are where it's the wrong fit. Handing Haiku something like a 12-file refactor is asking for a re-do. Large-scale refactors belong with Opus, along with complex debugging, architecture decisions, and high-stakes changes. Everyday feature work, bug fixes, tests, documentation, and code review go to Sonnet, the recommended default. Type `/model` to change models mid-session, so dropping to Haiku for a formatting pass doesn't commit you to it for the rest of your work.